The Anthropic account team handles requests for self-hosted Claude Managed Agents, which is available on request. A developer whose organization doesn't have it yet contacts that team to ask for access. Someone who belongs to a Claude Console organization that already has access needs no new request: that person signs in to the Claude Console at https://platform.claude.com and switches to the organization that holds the access.